`session_request` is a Terraform output in the `managed-agents/coding-agent` example of the `anthropics/terraform-provider-anthropic` GitHub repository. It renders the whole request body for starting a session. Print it with:

```bash
terraform output -raw session_request
```

The printed body can be passed to the SDK's method for creating a session.